**Q: The Marketing plugin's brand review only starts if I type the slash command, right?**

No, the slash command is only one of two triggers. The `brand-review` skill in Anthropic's Marketing plugin (repository anthropics/knowledge-work-plugins) starts when a user runs `/brand-review`, and it is also triggered when a user asks to review, check or audit content against brand guidelines. A plain request such as "check this newsletter against our brand guidelines" fits that second trigger. For the command form, the skill's argument hint is `<content to review>`, which shows what goes after the command:

```
/brand-review <content to review>
```